Priya runs developer training at a logistics firm and wants an example of an AI agent that follows a team's written incident procedure instead of improvising. Anthropic's GitHub repository anthropics/cwc-workshops has one in its "Ship Your First Managed Agent" workshop, a sample that is not maintained. The workshop builds an on-call agent on Claude Managed Agents for a fictional e-commerce stack, and its first part gives that agent a skill named `incident-triage-runbook`. The skill is the SRE team's runbook for triaging production latency and error-rate incidents.

The description at the top of its `SKILL.md` file says when it applies: whenever the agent is investigating an incident, a latency spike or elevated error rates, or when someone asks "what caused X" about a production service. Priya can find the file at `ship-your-first-managed-agent/skills/incident-triage-runbook/SKILL.md`.